**Shift+Tab and Claude Code's permission modes**

Shift+Tab cycles through the permission modes in Claude Code, which control what the agent does without asking:

- `auto` auto-approves with a background safety check. It is available on supported models, unless the organization has turned it off in managed settings.
- `manual` asks before risky edits or commands.
- `acceptEdits` lets file edits go through but still asks before running commands.
- `plan` is read-only; it proposes a plan and waits for approval.